Thinking tokens, the tokens Claude produces while reasoning before an answer, are billed as output tokens on Claude Platform. Every one of them is charged, whether the developer sees the thinking or not. In the Messages API, setting `display` to `"summarized"` inside the `thinking` object fills thinking blocks with a readable summary, and it leaves the price unchanged. These two Python settings therefore cost the same for the same thinking:

```python
thinking={"type": "adaptive"}
thinking={"type": "adaptive", "display": "summarized"}
```